Running a software inventory on a shared Windows lab PC, a desktop support engineer signed in with his admin account and saw no trace of the research tool that three graduate students swear they used there.

He was looking in the wrong profile. On Windows, the now-closed Claude Science desktop app installs per user, not machine-wide, and registers under the signed-in user's **Settings > Apps > Installed apps**. In each student's profile he should check these locations:

```
%LOCALAPPDATA%\Programs\ClaudeScience   the program
%LOCALAPPDATA%\ClaudeScience            launch logs and state
```

The app also keeps a sandbox state folder under `%LOCALAPPDATA%`. Because `%LOCALAPPDATA%` belongs to whichever user is signed in, his inventory has to cover every user profile on the PC. Claude Science itself is now in Claude, and the standalone app has closed.